When the Wi-Fi drops at a climbing gym, the front-desk tool that asks Claude for route descriptions crashes inside its own error logger. The logger tries to read a response header from the error, but no response ever arrived.

An `Anthropic.APIError` caught from the Anthropic TypeScript SDK carries the response's status in `err.status` and its headers in `err.headers`. Both properties are `undefined` if there was no response. Optional chaining (`?.`) makes the header read safe in either case:

```typescript
try {
  await client.messages.create({
    max_tokens: 1024,
    messages: [{ role: "user", content: "Describe the new overhang route" }],
    model: "claude-opus-5-6"
  });
} catch (err) {
  if (err instanceof Anthropic.APIError) {
    console.log(err.status, err.headers?.get("retry-after"));
  } else {
    throw err;
  }
}
```

With an error response from the Claude API, the log shows the status and any `retry-after` value. With the network down, both print as `undefined`.